**Reading `no domain is permitted` in a web tool error**

The phrase `no domain is permitted` shows up in the text of a `url_not_allowed` error in Claude Managed Agents (beta) multiagent sessions. It means that the `allowed_domains` lists combined for an agent have no domain in common. The web tool, `web_search` or `web_fetch`, stays available to that agent, yet each call fails with this error, and the tool description tells the model the same. To avoid it, keep the `allowed_domains` of every agent listed in `predefined_agents` inside the `allowed_domains` of the session's agent.